When users will notice a change, for instance because previously accepted input is now rejected or the error type differs, the change needs a changelog note, bug fixes included. It therefore can't use a hidden commit type. The hidden types are `test` and `ci`, and an entry with either makes CI fail the PR whether or not a `!` is present. Nine types are allowed for an entry:

```
feat, fix, perf, revert, chore, docs, style, refactor, build
```

The `CLAUDE.md` of the anthropic-sdk-rust repository sets this list.